**Q: Where is it safe to split work between agents?**

Three boundaries are named as effective in Anthropic's article "Building multi-agent systems: When and how to use them." The first is independent research paths: investigating "market trends in Asia" and "market trends in Europe" can proceed in parallel with no shared context. The second is separate components with clean interfaces, such as frontend and backend work running in parallel under a well-defined API contract. The third is blackbox verification, where a verifier only needs to run tests and report results and so does not require implementation context.